`SendEmailInput` is the input struct for an approval-gated `send_email` tool in the Claude API Go SDK's beta tool runner. It has one required string field, `To`, serialized as `to`. The handler receives a context and this struct, returns an `anthropic.BetaToolResultBlockParamContentUnion` and an `error`, and is the third argument to `toolrunner.NewBetaToolFromJSONSchema`, after the name and description.

```go
type SendEmailInput struct {
    To string `json:"to" jsonschema:"required"`
}

sendEmailTool, err := toolrunner.NewBetaToolFromJSONSchema("send_email", "Send an email",
    func(ctx context.Context, input SendEmailInput) (anthropic.BetaToolResultBlockParamContentUnion, error) {
        // approval gate, then the work
    },
)
```